**Q: I've seen skills, agents, hooks, and MCP servers mentioned as things inside a Claude Code plugin. How do they differ?**

They are all components, the pieces a plugin adds to Claude Code, and each does a different job:

- **Skills** are `SKILL.md` instructions. Claude loads them when they are relevant, and you can also run one yourself as a command.
- **Agents** are subagent definitions that Claude can delegate work to.
- **Hooks** are commands that Claude Code runs at points in its lifecycle, such as after every edit.
- **MCP servers** are tool servers that Claude Code connects to while the plugin is enabled.

These four aren't the complete list. A plugin can hold other component types as well, such as a hooks module written as JavaScript functions.